**Questions and answers: reaching the human teacher in AI School by MakeBox**

*What is AI School by MakeBox?*
It is a Claude marketplace plugin that brings MakeBox's AI school to Claude as an MCP App. Its listing describes practical lessons on AI assistants, agents, Codex, coding agents, MCP and SaaS, together with a personal learning path.

*Is a person involved in the teaching?*
Yes. Requests to a human teacher are part of what the listing describes, alongside reviewed answers and project scaffolding.

*Which component handles those requests?*
The component is `mentor-requests`. It covers four stages of a learner's request to the AI School by MakeBox teacher: preparing it, opening it, following it up and closing it.

*When is `mentor-requests` meant to be used?*
The listing gives cases such as wanting to ask the human teacher a question, checking replies, and adding details to a request.

*Can a learner get help working out what to ask?*
Preparing a question for the human teacher is one of the guided sessions named for `school-mentor`. The plugin lists two entries under that name, and this is the second, described as a patient AI-school mentor.

*What else does that mentor cover?*
Its other guided sessions include choosing a path, studying a lesson step by step and starting a project.